Priya builds an internal assistant for a logistics company on the Claude Agent SDK. She wants her own code to run at certain moments: just before the agent uses a tool, right after the tool returns, and once the whole job is over. Her first attempt reads the message stream and guesses where those moments fall.

Hooks are the Agent SDK feature for this. The SDK runs an agent loop in which Claude evaluates the prompt, requests tool calls, receives the results and repeats until it replies with no tool calls. A hook is a callback that fires at a specific point in that loop. For Priya's three moments, the events are `PreToolUse` (before a tool executes), `PostToolUse` (after a tool returns) and `Stop` (when the agent finishes). The Python and TypeScript SDKs both support these three events.